Friday's database migration worries a release engineer. If it goes badly, she does not want the team arguing late at night about whether to undo it, or how.

The change-request skill in Anthropic's Operations plugin puts a Rollback Plan in its output template: a step-by-step plan to reverse the change if needed. It has three parts:

```markdown
### Rollback Plan
[Step-by-step plan to reverse the change if needed]
- Trigger: [When to roll back]
- Steps: [How to roll back]
- Verification: [How to confirm rollback worked]
```

The trigger settles her "whether" question in advance by stating when to roll back. The steps answer "how". Verification covers what comes afterward, namely how to confirm the rollback worked. She runs `/change-request` with a description of the migration, and the plan forms part of the request.